Biostatistician review, institutional review board (IRB) approval, FDA feedback and the sponsor's TBD items are all still pending after the intervention details of a generated protocol have been written. The protocol carries the label "DRAFT for planning purposes" at that stage. These reminders are recorded as entries such as "Requires IRB approval" and "Sponsor TBD items require completion" in the example notes for `waypoints/02_protocol_metadata.json`, shown in Step 3 of Anthropic's clinical-trial-protocol skill.